# Two browser chats on Claude Managed Agents: a comparison

Claude Managed Agents are agents that Anthropic runs for you, with server-side sessions, sandboxed tools, and an event stream that your app consumes. The `managed-agents/` folder of Anthropic's claude-quickstarts repository on GitHub holds quickstarts for them, each a complete, runnable app that pairs Managed Agents with a real product surface. Two of these apps put an agent in a chat interface, and they connect the chat to the session in different ways.

| | `assistant-ui/` | `copilot-kit-ag-ui/` |
|---|---|---|
| Agent | Spreadsheet analyst | Personal finance assistant |
| Chat layer | Built entirely from assistant-ui primitives | CopilotKit, over the AG-UI protocol |
| Threads and sessions | Sessions are the thread list | An adapter maps each thread to a managed session |

In `assistant-ui/`, sessions are the only state. The sidebar is the result of `sessions.list`, and an old chat is its event log replayed through one pure reducer. A file attached in the composer uploads to the Files API and mounts into the sandbox before the message is sent. The app needs no third-party credentials.

The `copilot-kit-ag-ui/` quickstart relies on an upstream npm package, `@ag-ui/claude-managed-agents`. That adapter pairs every chat thread with a managed session and streams replies token by token. When the finance assistant wants to show numbers, it calls custom tools that render inline in the conversation as interactive charts, such as payoff timelines, growth projections and budgets. Sliders on the charts recompute on the client side.